**`ant beta:sessions delete`**

Running this `ant` CLI command permanently deletes a Claude Managed Agents session:

```sh
ant beta:sessions delete --session-id "$SID"
```

`SID` holds the ID of the session to remove. The deletion reaches beyond the session record. The session's event history, its container (the isolated compute instance where the agent's tools execute) and its checkpoints are all permanently deleted with it.